Model availability on Google Cloud's Agent Platform (formerly Vertex AI) is not uniform. The Claude models on offer differ among specific regions, multi-region locations and global endpoints. A Claude Code user whose chosen model and location do not match has two remedies: switch to a location that supports the model, or specify a model that the location supports. In Claude Code the location is set with the `CLOUD_ML_REGION` environment variable.